**Two engineers discuss a Claude Sonnet 4.6 screenshot agent**

*Ines maintains an agent that operates desktop software through the Messages API. She is moving it from Claude Sonnet 4.6 to Claude Sonnet 5.6.*

**Ines:** We're on an earlier version of the computer use tool. Can it stay?

**Marek:** Move to the computer use toolset. That applies whichever model you start from. Since you're leaving Sonnet 4.6, also update any code that rescales image coordinates, and budget for more image and text tokens. The same goes for teams leaving Sonnet 4.5, Sonnet 4 or Claude Haiku 4.5.

**Ines:** What if the API rejects one of our MCP servers?

**Marek:** Rename it.

**Ines:** And an advisor?

**Marek:** If Sonnet 5.6 rejects the one you use, replace it, and expect the advice to arrive encrypted. That step covers Sonnet 5.5, 5 and 4.6, plus Haiku 5.5 and 4.5.

**Ines:** Long runs clear old tool results, and we drop tools once a stage finishes.

**Marek:** Test the clearing on Sonnet 5.6. For dropping tools mid-conversation, use `tool_removal` blocks.

**Ines:** Our dashboard waits for text before it displays anything.

**Marek:** Then show progress and avoid timeouts. Applications that stream thinking summaries or use LiteLLM need the same care.

**Ines:** Anything for the operations team?

**Marek:** Two conditional items for your starting model. With a Priority Tier commitment, plan capacity without Priority Tier. For calls through Claude Models on Google Cloud (Google managed), replace the regional endpoints.